`error_max_structured_output_retries` is an example of an error result in the Claude Agent SDK, connected with structured outputs, where validation against the schema has a retry limit. A single-shot `query()` call first yields such an error result as a message and then throws in TypeScript or raises in Python. The message loop should therefore sit inside `try`/`catch` or `try`/`except`. In TypeScript:

```typescript
try {
  for await (const message of query({
    prompt: "Research Anthropic and provide key company information",
    options: { outputFormat: { type: "json_schema", schema: schema } }
  })) {
    // handle messages
  }
} catch (error) {
  console.error(`Session ended with an error: ${error}`);
}
```